Bao is experimenting on a game server's networking code and pushes a dozen half-finished commits a day. He commented `@claude review stop`, yet Claude reviewed the very next push.

His repository is set to **After every push** in Code Review, the managed service that reviews GitHub pull requests. In that mode, a pull request keeps getting reviews on pushes after `@claude review stop`. That command ends a subscription made with `@claude review always`, in repositories set to **Manual** or **Once after PR creation**.

To stop the reviews on this one pull request, Bao converts it to a draft, because automatic reviews skip drafts. He can push as often as he likes while it stays a draft. When he marks it ready for review again, a review starts.